**Q: Quick check: the Third Bridge plugin for Claude pulls from Third Bridge's own collection of expert material, right?**

Yes. With the Third Bridge plugin, listed in the Claude marketplace, users query Third Bridge's Library of expert content and data. The stated aim is to extract high-quality, reliable information from that Library for use in financial and business analysis. Third Bridge calls the Library "best-in-class" and "substantial", and both adjectives are the company's own description of its collection. The queries go to Third Bridge's database, and the plugin lists a single tool, `third_bridge_content_query`.